**While streaming a strict tool call from the Claude API, I got a tool block that never closed and had half its input. Should I run the tool anyway, or send the block back so Claude finishes it?**

Do neither. When a strict tool call is streamed, its block can remain open with the input cut short. Use the stop reason as your signal: execute the tool only when the response's stop reason is `tool_use`. With any other stop reason, leave the tool unexecuted.

Keep the open block out of your next request as well. This caution still applies with fine-grained tool streaming, the unbuffered mode enabled by `eager_input_streaming: true`, where a strict tool's input can also arrive in larger parts or all at once at the end.